**Endpoint type and its hostnames in cURL**

The endpoint type of Claude Models on Google Cloud (Google managed) fixes the host of a cURL request and also the `locations` segment of its URL.

| Endpoint type | Host |
| --- | --- |
| Global | `aiplatform.googleapis.com` |
| Multi-region | `aiplatform.us.rep.googleapis.com` or `aiplatform.eu.rep.googleapis.com` |
| Regional | `{region}-aiplatform.googleapis.com` |

In the regional pattern, `{region}` stands for a region name such as `us-east5`. A shell script that switches from one type to another has both the host and the `locations` segment to update.